**Azure shop here. To put vault credentials from self-hosted Claude Managed Agents in Key Vault, do I give the server the vault's name and region?**

Neither one. The server locates the key vault by its URL, and `secret_store.region` belongs to AWS Secrets Manager only. Three settings are required for Azure:

```yaml
secret_store:
  type: azure_key_vault
  vault_url: https://my-vault.vault.azure.net
  prefix: agents-
```

`secret_store.type: azure_key_vault` selects the store, and `secret_store.vault_url` holds the key vault's URL. `secret_store.prefix` is the text that starts the name of every secret the server creates. For Azure Key Vault it has to end with `-`, so `agents-` fits the rule while `agents/` and `agents_` do not. If you leave out `secret_store.type`, vault credentials stay in the server's database.